Summary-plus-three trimming is a way to use threshold compaction (beta, `compact_20260112` edit) on the Claude API: when a `compaction` summary block arrives, your code replaces its message list with that block and the last three messages. Two situations make the swap unsafe. In the first, an async tool call was still running at the block. In the second, one of the three messages holds a `tool_result` block for a call made before them. Those calls need the original messages, so keep your list, append the response, and continue the request.

```python
messages.append({"role": "assistant", "content": response.content})
```